One morning a freelance web developer, Lena, notices that a Claude Code plugin she has relied on for months no longer loads. She changed nothing. Checking where it came from, she sees its name ends in `@claude-community`.

That suffix explains the symptom. `claude-community` is the community plugin marketplace for Claude Code, kept in the `anthropics/claude-plugins-community` GitHub repository. It is deprecated, and plugins installed from it may stop loading.

Lena needs a copy from somewhere else. If she signs in to Claude Code with a claude.ai account, she can switch to the plugin's copy on claude.ai. If she signs in another way, or the plugin isn't on claude.ai or doesn't sync, she looks in the official `claude-plugins-official` marketplace or the author's own marketplace. Either way, she then disables the community copy.